**Why a deletion preview's file count can be off**

A path that matches twice adds two to the total, while a file whose name contains a line break adds nothing. Those quirks make the `rm` count in the Blast Radius mod for Claude Code an approximation. The mod gets its counts from `find`. For size it uses `du -k`, which gives space on disk rounded to the nearest kilobyte. Only the first 10 files are listed by name, and measuring a very large tree may need a few seconds.